# When Claude Code steps in on a mod

A mod changes Claude Code's behavior through hooks, and Claude Code sometimes overrides what mods do. Each of the following cases has its own message and its own recovery.

The broadest case involves the hooks worker, the single thread that installed mods share. If it stops three times and Claude Code can't trace the stops to one mod, it unloads all mods except the built-in ones, and mods installed by an organization are unloaded too. The transcript of any interactive session then shows `hooks: mods that run in the hooks worker are off for this session: it crashed 3 times`. The command `/reload-plugins` loads the mods again.

A narrower case arises in auto mode, where a server-side classifier reviews tool calls. When a hook edits a call's input after the review, the review no longer describes what would run, and the call is denied with `a hook changed this call's input after the model wrote it`. The source of the edit may be a mod's `tool.call` or `turn.step` hook or a `PreToolUse` settings hook; the message leaves that unstated. Claude is told to issue the call once more as recorded. Should that attempt fail as well, the hook is changing the input every time, and the user either turns off the mod or hook, or exits auto mode and approves the call personally.

The mildest case follows an interruption. After the user stops a turn, with Esc for instance, a mod that tries to start its own work is blocked and the toast `stopped · type a message to continue` appears. Nothing is broken. The next message lets mods start work again and some of it resumes automatically. Asking again or running the mod's command recovers the rest.